**Q: Once my bot is in a Zoom Video SDK session, how do I find out the session's name and ID, and whether the bot is the host?**

The Zoom plugin's Linux Video SDK session-join example, in the anthropics/knowledge-work-plugins repository, does this in `BotDelegate::onSessionJoin()`. It calls `getSessionInfo()` on `video_sdk_obj`, the SDK object, to get an `IZoomVideoSDKSession*`. After a null check it prints `getSessionName()` and `getSessionID()`. The local user comes from `session->getMyself()`, and the example prints that user's `getUserName()` and `isHost()`.

```cpp
IZoomVideoSDKSession* session = video_sdk_obj->getSessionInfo();
if (session) {
    printf("  Session Name: %s\n", session->getSessionName());
    printf("  Session ID: %s\n", session->getSessionID());

    IZoomVideoSDKUser* myself = session->getMyself();
    if (myself) {
        printf("  My Name: %s\n", myself->getUserName());
        printf("  Is Host: %s\n", myself->isHost() ? "Yes" : "No");
    }
}
```